Operators at a 3D print farm want to send their assistant new instructions while it is running slow model-slicing commands, so the developer looks for a switch to flip on sessions that are already open. Claude Managed Agents has the capability, called async tools, but not as a later switch. `async_tools` is create-only and off when omitted, so existing sessions created without it stay that way. New sessions opt in, as in this TypeScript call:

```ts
const session = await client.beta.sessions.create({
  agent: agent.id,
  environment_id: environmentId,
  async_tools: { type: "enabled" },
});
```

With it enabled, the agent keeps working and reads messages while its tool calls run. The setting also changes how the client answers calls, so the farm's code for responding to tool calls must be reviewed against the async tools rules before it is turned on.